**I believe someone is infringing my copyright, and separately I'd like some content from Claude taken down. Where does Anthropic explain how to report either one?**

Both are handled in the Claude Help Center's "Privacy and legal" collection at support.claude.com, in two different articles. For the suspected infringement, read "I think a user is infringing my copyright or other intellectual property. How do I report it?", which applies to other kinds of intellectual property as well as copyright. For the content itself, the article to open is "Reporting, Blocking, and Removing Content from Claude", which explains how to report content, block it and remove it.